**Testing for "no value" in each SDK language**

Checking whether a Usage and Cost Analytics API row has a project or tags takes a different test per language. Python uses `None`, Ruby uses `nil` and Java uses `Optional.empty()` for both fields. Go treats them differently: missing tags are `nil`, but a missing project ID is the empty string `""`. The fields to test are `tags` (`Tags` in Go and C#) and `claude_project_id` (`ClaudeProjectID` in Go and C#, `claudeProjectID` in PHP, `claudeProjectId` in Java). They appear in beta reports that use the header `analytics-usage-cost-2026-08-24`.